**Permission prompts and unsent messages in Claude Code**

Permission prompts in Claude Code, along with the questions that Claude asks you, got new timing in version 2.1.339 (December 7, 2026). That release changed both to wait while you have an unsent message. Answering became possible once the unsent text was out of the way, and there are three ways to deal with it: send the message, clear it, or stash it. The stash shortcut is Ctrl+S.